**First thing to check when late instructions save nothing**

Before expecting lower costs from appending operator instructions later in a Claude Messages API conversation, confirm that the request asks for prompt caching at all. Caching is opt-in. Adding a `role: "system"` message to `messages` keeps an existing cached prefix intact, which is what the feature is designed for, but the message writes nothing to the cache on its own. The setting to look for is `cache_control`: one option is a breakpoint on a specific content block, and the other is the top-level field for automatic caching. A request with neither has no cached prefix to protect.